**A months-old session's files and the end of a deployment**

Old sessions lose their files just as recent ones do when self-hosted Claude Managed Agents is removed from a Kubernetes cluster, since the `/workspace` volumes are deleted. Copying files first is how you keep them. Secrets disappear too, along with any database that shares their namespaces, though one hosted elsewhere is left alone. Disks may linger under a `Retain` reclaim policy until you delete them. The boundary of all this deletion is the pair of namespaces `cma` and `cma-server`.